A colleague emails a pharmacologist only an accession number and the words "this might be useful." She does not yet know the species, the kind of assay or how much disk space the study would take.

The opening stage of the GEO/SRA workflow in the nextflow-development skill, part of Anthropic's bio-research plugin, answers these questions before anything is downloaded. It queries NCBI/SRA, gets the study's metadata, detects the organism and identifies the data type. A summary is then shown to the user, covering organism, genome, data type, pipeline, sample count and download size. In the workflow's example for GSE309891, the summary reads organism Human, genome GRCh38, type RNA-Seq, pipeline rnaseq, 12 samples (6 treated, 6 control) and size ~24 GB. With that in front of her, she reaches the first decision point, where she confirms the genome and pipeline.